The course quiz for Teaching AI Fluency on Claude Academy is listed with a duration of 9 minutes. It is the final quiz of the course and contains 12 questions. A learner passes with 80% or higher, and a pass adds the completion badge to the learner's account.